**Q: I turned thinking on in my Claude API requests and some now end with no answer text at all. My `max_tokens` is sized for a short reply. Doesn't it only count the visible text?**

No. With thinking on, `max_tokens` covers thinking and tool calls as well as text. All three draw from the same per-response cap, so a value sized for the visible reply alone can be used up by thinking or a tool call before any answer is written. The API then ends the request.

Raise `max_tokens` above what a healthy response needs in total, counting its thinking, its tool calls and its final text. Treat the parameter as a backstop for replies that run long, and rerun your eval after changing it.